**Offboarding runbook: a member leaves a Claude Platform organization**

Use this runbook when someone departs or moves off a project. A workspace is the unit inside a Claude Platform organization that holds members, service accounts and API keys.

**1. Look at the organization role first.** Organization admins and billing members cannot be taken out of a workspace while they hold those roles, and their workspace roles are fixed too. The single exception is upgrading a billing member to Workspace Admin. To reduce their access, change the organization role.

**2. Expect leftovers after a demotion.** Moving an admin or billing member down to user or developer ends their access to all workspaces except the ones where a role was assigned to them manually. Check those workspaces and remove the person where needed.

**3. List the keys and predict each outcome.**

| Key | Result of removing the person from the workspace |
| --- | --- |
| Personal key | Stops working in that workspace shortly afterward |
| Service account key they created | Keeps working |
| Workspace key (legacy, no owner) | Keeps working |
| Their key in the Claude Code workspace | Stops working, because it is bound to its creator |

A service account key does stop working in a workspace shortly after the service account itself is removed from that workspace.

**4. Treat removal from the organization as final for personal keys.** Claude Platform archives a user's personal keys when that user leaves the organization. A later re-invitation does not restore them, so a returning member has to create new keys.